**The `error` string of a failed telemetry destination test**

`error` is the string field on a `failure` result from the Claude API endpoint `POST /v1/organizations/telemetry_destinations/{destination_id}/test`. It describes why the test span was not delivered, and it includes the HTTP status code when the destination returned one. Example values are `HTTP error (status 403)`, `timeout` and `TLS failure`. The message has the same form as the destination's `delivery_health.last_error`.